**Invalid file type (400) in the Files API**

Invalid file type is a 400 error that occurs when a file uploaded with the Files API is referenced from a content block of a different kind. In a Messages API request, a `file_id` (the identifier returned at upload) goes in a `document`, `image` or `container_upload` block, and the file's type has to match the block's type. Using an image file in a `document` block is one example of a mismatch.